Before configuring authentication for the Zoom REST API, a newcomer is advised to learn how the API is designed. The topics to understand are base URLs and regional endpoints, how the `me` keyword may be used, Meeting ID versus UUID, double-encoding, and time formats. All of them are gathered in one file, `concepts/api-architecture.md`. The advice and the file both come from the `build-zoom-rest-api-app` skill in the partner-built Zoom plugin for Claude, part of Anthropic's knowledge-work-plugins repository.